A user who has a personal PreToolUse hook in Claude Code and then installs a plugin with its own PreToolUse hook will find that both of them fire. Nothing was overwritten, because plugin components are added next to the existing configuration, and for hooks this behavior is called stacking. Name conflicts are avoided for other component types: a plugin's commands, agents and skills cannot collide with the user's, thanks to namespacing under the plugin name.